The Patsnap IP Plugin, listed in the Claude plugin marketplace, includes one connector and seven skills. The connector is named Patsnap IP and connects to connect.patsnap.com. The skills are competitive-patent-analysis, ip-eou-investigation, ip-fto-search, ip-innovation-harvesting, ip-novelty-search, ip-portfolio-analysis and patent-search-report-reviewer. Patsnap makes the plugin, which is meant for patent search, analytics and IP intelligence in an AI assistant.